A veterinary booking company runs its chat assistant on Claude Platform on AWS and wants each request attributed to the clinic that sent it. The developer assumes she must open a second organization on the Claude API just to register the clinics.

She doesn't need one. The feature that fits is user profiles: an end customer such as a clinic has a user profile, and requests that carry the profile's ID are attributed to that customer. On Claude Platform on AWS, she creates these profiles in her own Claude Platform on AWS organization. The calls use that platform's base URL and that platform's authentication.

One permission step comes with this. The calling principal, meaning the identity that makes the calls, needs the user profile IAM actions. She should confirm that the identity her onboarding service runs under has those actions before it starts registering clinics.